**One command ignores the limits on one laptop**

At a print shop's software team, Tomás administers six Macs with identical configuration. On five of them, a certain build command can't write outside the project folders during a coding session. On the sixth, the same command succeeds.

Tomás should look at `sandbox.excludedCommands` in that user's own Claude Code settings. In a Claude Desktop Code session where the sandbox runs, a command that matches this setting runs unsandboxed. It still passes through Claude Code's regular permission flow first, and only then runs outside the sandbox.

An unsandboxed shell command isn't held to the sandbox's limits: it can reach hosts outside `allowedEgressHosts`, the network allowlist, change files outside `allowedWorkspaceFolders`, the list of allowed folders, and read files outside the working directories. Because the setting lives in the user's settings, devices with the same deployed configuration can behave differently.